**Q: Claude built our program toolkit in Excel. Now I need a schedule for year one. New document, or can it go in the same file?**

It can go in the same workbook. In the same conversation, ask Claude to add a new sheet with a detailed implementation timeline, and request Gantt-style visual formatting, in which phases appear as bars across a calendar. A useful breakdown of the first year has five phases:

1. Planning/partnership development
2. Staff hiring and training
3. Participant recruitment
4. Program launch
5. Ongoing operations

Ask Claude to include key milestones, dependencies and decision points as well. The resulting sheet is meant to help you get the program off the ground.